**Is there a short checklist of setups where pictures from an MCP tool can never reach Claude?**

Four conditions make the Claude API's MCP connector (beta), which links the Messages API to remote MCP servers, drop tool images every time:

- The request doesn't carry the `mcp-client-2026-11-21` beta header.
- The tool reports an error.
- The model is Claude Mythos Preview or a Claude 4.7 or earlier model, such as `claude-opus-4-7`.
- The request goes to a Microsoft Foundry deployment hosted on Azure.

Any one of them is enough. A `text` block then replaces the image for both you and Claude, and the response continues. Clearing all four makes delivery possible but not certain, because the API can also omit images for other reasons, such as size or format.